Error reporting and telemetry to Anthropic are off by default when Claude Code runs on Amazon Bedrock, Google Cloud (Google managed), Microsoft Foundry, or Claude Platform on AWS. This default does not stop all communication with Anthropic: some traffic still reaches Anthropic from Claude Code on these four providers, and you can opt out of that traffic.